**Q: What will the Verification Portal actually ask me during EFS setup on Claude Platform? I'd like to collect answers from other teams beforehand.**

Expect two questions about each organization. The setup prompts for Enterprise Frontier Safeguards (EFS), a beta program, ask how the organization is used, meaning internal use or customer use, and whether it processes PHI (protected health information). Base the first answer on real use, and note that you can't undo selecting **Customer use** yourself.

While you're in the prompts, check that every organization you need is offered for linking, since an unlinked organization can't use EFS. When one is missing and the prompts give no reason, contact Anthropic support.